Port 3000 is what a preview server entry in Claude Desktop's Code tab uses when you don't specify one; a server listening elsewhere needs the number set in `port`. The preview normally opens `http://localhost:<port>`, and pointing it at another address, such as `https://localhost:8443`, is the job of `url`. A localhost `url` must match the entry's port and have no path or query. Handling of port conflicts is controlled by the boolean `autoPort`. All three fields belong in a `configurations` entry of `.claude/launch.json`.